Authentication for Vercel's command-line tool, the Vercel CLI, and the linking of a project are two steps that a developer working in Claude Code can leave to automation. They are handled by the Vercel plugin from the Claude plugin marketplace, a plugin whose purpose is to deploy and manage Vercel applications from within Claude Code.